After rebuilding the virtual machine that hosts his company's proxy for Claude Code, an administrator sees it start cleanly and pass traffic. Only later does he notice that the team's custom request-handling program never seems to run, and the startup log contains `agent_proxy_hook_missing`.

That line means the self-hosted Agent Proxy found no `request` file in the hooks folder, or found no hooks folder at all. The proxy still runs in that case, but without a request hook, so whatever the team's hook was written to do isn't happening. To fix it, he installs the hook and reads it, then restarts the proxy. The line is logged at start, so the startup log is where he confirms that the message is gone.